Skill versions must match between a coordinator and its subagents in self-hosted Claude Managed Agents releases after 0.17.0. If they write the version of one skill in different ways, sessions don't start. The value `latest` counts as different from the newest version number, even though both may look equivalent. Choose one value for the skill and point the coordinator to the updated subagents.